A grocery chain has an agent that runs on a schedule each morning to draft restocking lists. One week the lists look wrong, and the developer wants the automatic runs held while she tests fixes by hand.

In Claude Managed Agents (beta), a deployment starts sessions on a schedule, and there are two ways to halt it. Pausing the deployment stops new scheduled runs while still allowing manual runs, which matches her need to test. Archiving the deployment ends the schedule permanently, so it fits only when the chain is finished with the morning job.

Neither action touches work in progress. A session that was already running when she paused or archived the deployment keeps running. If this morning's session is still producing bad lists, she stops it separately by sending a `user.interrupt` event, which halts the model response immediately, though a running tool call can complete first.